# Design Note: Memory Versus Storage in the mcpdo Daemon

MCP Inspector v2 splits `mcpdo` into front-end commands and a long-running daemon, `mcpdod`. That split decides where each kind of state lives.

## State in the daemon's memory

While running, the daemon holds these items per open connection:

- the live MCP connection and, for a stdio server, the child process whose parent is the daemon;
- the resolved configuration, with stdio `env:` values pulled from the secret store;
- the OAuth tokens an HTTP connection is using, which the daemon also re-reads from the store when it re-dials a dropped transport;
- any elicitation (a server's request for user input) that a non-interactive command left parked, kept until it is answered or its 10 minutes run out.

## Why the fallback store is a file

A memory store belongs to one process, so it could not carry a token between an `mcpdo` command and the daemon. On a host that lacks an OS keychain, mcpdo therefore never falls back to memory automatically and uses the shared `secrets.json` file. That file is plaintext unless you supply a key. A user who explicitly sets `MCP_INSPECTOR_SECRET_STORE=memory` still gets the memory store. The warning about the store is printed once for each `connect`, not on every command.

## What a crash shows about the split

A daemon crash drops every connection it held, and stdio servers normally end because their stdin is gone. Stored secrets and OAuth tokens come through unchanged. The following `mcpdo` command brings up a new daemon that removes the stale socket, reclaims the lock and writes a new token, after which `mcpdo connect` must re-establish each connection.